**Ask each time in non-interactive mode, SDK integrations, and mobile cloud sessions**

The **Ask each time** choice for Claude Code's **Switch models when a message is flagged** setting pauses at a safety-flagged request to let you switch models or edit and retry. Some environments change that. In non-interactive mode, and in SDK integrations that can't show the prompt, a flagged request ends the turn with a refusal instead. In cloud sessions on the mobile app, editing and retrying is not supported, so you switch models or continue the session from a desktop browser or the desktop app.